A substitute covering a sixth-grade reading class watches five students finish early. The plan mentions something for them to do, but nothing about it appears on their worksheets.

The ELA reference of Anthropic's `k12-lesson-differentiation` skill treats that gap as a failure. Its rule R5 requires an anchor activity, a standard-aligned task for early finishers that is "not busywork." The activity should connect to the lesson's ELA strand, and the examples given are independent reading and a writer's notebook extension.

Placement is spelled out. The activity is written in student-facing language in `shared.anchor_activity` and printed on every student material, so the below, at and above tiers all receive it, and it also appears in the teacher plan. An anchor activity that exists only as a description in the plan does not meet the rule. Under R5, those five students would have found their next task on the page in front of them.